**Thinking blocks**

A thinking block is a content block with type `thinking` in a Claude Messages API response. Thinking blocks carry the reasoning Claude did before answering, and they come ahead of the answer. A block holds either a summary of the thinking or no text at all, and it never holds the raw thinking. Setting `display` to `"summarized"` within the `thinking` parameter fills each block with a readable summary.